An Owner who can't create tokens for an MCP tunnel in claude.ai should check whether API key creation is turned on, because token creation depends on that setting. It is one of the organization prerequisites for MCP tunnels in Claude Enterprise. The others are the Enterprise plan, an Owner, a location in a supported region, and access to the feature itself, obtained by asking the organization's Anthropic account team.